**Self-hosted runner sessions and `managed-settings.json`**

The self-hosted runner received a breaking change in Claude Code 2.1.340, released on December 8, 2026. Its sessions were changed to use the cloud provider and the sign-in command found in `managed-settings.json`, with the usage landing on the organization's own cloud bill. Any cloud provider or sign-in command in that file that isn't wanted should be deleted before updating.